**Does flipping `toolSearchEnabled` touch anything besides tool search? We run Claude Desktop against Foundry.**

It does. The main job of `toolSearchEnabled`, a boolean key for Claude Desktop on third-party (3P) deployments since version 1.21459.0, is to load MCP tool definitions only when Claude needs them. On Foundry, however, the same key also switches Claude Code's other betas. That side effect applies as well on Vertex AI, Bedrock and Bedrock Mantle when a base URL is set.

Tool search on Foundry is off unless the key is `true`, so setting it there is a decision about those other betas too. On Vertex AI, Bedrock and Bedrock Mantle with no base URL, the key has no effect at all.